**Restoring a single multiagent setting to its default**

Sometimes one part of an agent's delegation setup should return to its default value. An update in the Claude Managed Agents beta does this when that setting is given `null` within the `multiagent` block, rather than nulling the block itself. Null here means "use the default", which isn't always off. With the `multiagent_20261001` type, dynamic workflows are enabled by default, so this update body switches them on through the `workflows` setting:

```json
{"multiagent": {"type": "multiagent_20261001", "workflows": null}}
```